**From pretrained model to helpful assistant**

Pretraining alone does not make a language model inherently good at answering questions or following instructions. The helpful and safe Claude assistant was created with further training, specifically reinforcement learning from human feedback, abbreviated RLHF. In the Claude Cookbook's RAG (Retrieval Augmented Generation) guide from July 2, 2024, the Claude 3.5 Sonnet judge rejected an answer that spoke only of "finetuning and optimization" and missed this distinction.